An AI-generated summary of a Zoom cloud recording arrives as a JSON file whose type is `SUMMARY`. Closed captions arrive in VTT format under the type `CC`. The full meeting transcript is the one file offered in either format, VTT or JSON, and its type is `TRANSCRIPT`. These values are listed in the partner-built Zoom plugin's AI Companion Integration guide for Zoom's Cloud Recording API.